Seasonal menus at a catering company stay relevant for about a month. Its Go ordering assistant uploads each menu for Claude to consult, and the developer keeps a calendar reminder to retire old ones.

The Claude API's Files API can give an upload an end time. In the Claude API Go SDK (1.65.0 or later, using `client.Files` with no beta header), the `ExpiresInSeconds` field of `anthropic.FileUploadParams` takes a whole number of seconds, counted from the upload. Allowed values run from 3,600 (1 hour) to 7,776,000 (90 days). Thirty days is 2,592,000 seconds:

```go
// menu is the opened menu file
meta, err := client.Files.Upload(ctx, anthropic.FileUploadParams{
    File:             anthropic.File(menu, "autumn_menu.pdf", "application/pdf"),
    ExpiresInSeconds: anthropic.Int(2592000),
})
```

The expiry can't be changed after the upload, messages that reference the expired file fail, and expiry isn't a guaranteed-deletion control.